The knowledge-wiki quickstart in anthropics/claude-quickstarts has two stages, building the wiki and asking it. In the asking stage, the developer's agents mount the wiki read-only. The wiki itself is plain markdown in a Claude Managed Agents memory store, produced earlier by reading the corpus once. Each question gets its own session, one session per question, and the agents cite every fact they give in an answer.